**Q: I'm new to administering our Claude Team plan. Where do I click so that colleagues can find our organization when they sign up?**

The feature you want is organization discovery, available on Team and Enterprise plans for organizations without single sign-on (SSO) enabled. To turn it on:

1. Log in as an Admin, Owner or Primary Owner.
2. Open Organization settings > Organization and access. Your organization's domains are listed at the top of the page.
3. Find the domain you want users to search for and click the toggle under Discoverable.
4. Under User provisioning, find New member approval and choose "Approve automatically" or "Require admin approval."

That last choice decides whether people who ask to join are added right away or wait for an admin to approve them.